**Q: I got Zoom error 4700 and added the missing scope to my app. My guess is I also have to get a new token before it works. True?**

True. Code `4700` arrives with HTTP 401 and means the access token lacks the required scopes, the permissions granted to the token:

```json
{
  "code": 4700,
  "message": "Invalid access token, does not contain scopes."
}
```

The common-errors reference in the partner-built Zoom plugin, from Anthropic's `knowledge-work-plugins` repository, lays out the fix in three steps. Open your app on Zoom Marketplace, add the required scopes (its example is `meeting:write:admin`), and then request a new access token with the updated scopes.